The `LOCALAPPDATA` environment variable doesn't decide where Claude Desktop on Windows looks for a per-user OpenSSH client. Such a client, supported in Claude Desktop 4.4212.0 or later for SSH remote sessions, is named by an `sshClientPath` value that starts with `%LOCALAPPDATA%\`, such as `%LOCALAPPDATA%\Programs\Git\usr\bin\ssh.exe`. Claude Desktop looks in `AppData\Local` under the user's profile folder, and it does so even if `LOCALAPPDATA` points to another location on the device.